# Decision guide: setting up the ip-legal plugin

Three decisions face a new user of the cold-start-interview skill in `ip-legal`, a plugin from Anthropic's `anthropics/claude-for-legal` repository on GitHub.

**Is this the right plugin?** The interview's preamble describes the audience as people who manage trademarks, copyrights, patents, trade secrets and open source obligations. The work covered is clearance, enforcement, portfolio tracking and IP clauses in agreements. If your practice lies elsewhere, run `/legal-builder-hub:related-skills-surfacer`.

**Project scope or user scope?** This question arises only when the working directory is inside a project; in your home directory the check passes silently. Claude warns a single time, before the orientation, that a project-scoped install can read files only in the current directory.
- If Claude will need documents from Downloads, Documents or Dropbox, pause and reinstall user-scoped, following QUICKSTART.md.
- If you are willing to move files into the folder, confirm that you will continue with project scope.

**Two minutes or fifteen?**
- The 2-minute setup records your role, practice setting, jurisdiction and IP areas (trademark, patent, copyright, trade secret, open source software). Enforcement posture, approval thresholds and brand watch receive working defaults.
- The 15-minute setup adds your real enforcement posture (aggressive, measured or conservative, with actual triggers), an approval matrix for each letter type, a brand watch list and watch service, an acceptable-use policy for open source software, an outside-counsel roster and a portfolio register.

If you object to the time, the skill has an argument ready for Claude to offer. Every command in the plugin reads the configuration that the interview writes, so generic settings produce generic output. Your real approval chain, cease-and-desist trigger and brand watch list are, in the skill's words, the difference between "a legal AI tool" and "a tool that works the way you work."